**Q: If I add the Kpler plugin from the Claude marketplace, could Claude accidentally change or delete something in our Kpler data?**

No. The Kpler plugin listed in the Claude marketplace is an MCP connector, and the access it gives Claude to Kpler's maritime and commodities intelligence is read-only. Its listing states the limit directly: "All operations are read-only; the connector cannot modify any data in Kpler's systems." Claude can retrieve information through the connector, such as trade flows or vessel positions, and use it to answer a question. No operation in the connector writes, edits or removes anything on Kpler's side.